**Some of our customers aren't eligible for EFS. Do we have to turn them away from everything we sell?**

No. With Enterprise Frontier Safeguards (EFS) on Claude Platform, the answer differs by offering. A promptable offering, where end customers send Claude open-ended instructions and get open-ended output, can serve only eligible end customers with EFS. You can still serve the others with standard data retention and human review.

A non-promptable offering, whose limits your product enforces with guardrails, can serve all of its end customers. Eligibility is required only of those who store their own safety data and review their own Safety Cases.

For EFS on a cloud platform, including Claude Platform on AWS, start with the requirements for each kind of offering. For zero data retention on a non-promptable offering, ask your account team how the eligibility check applies.